A game studio builds its character dialogue on the Claude API and forms a new team for each title. Whenever a project starts or ends, the platform engineer clicks through the Claude Console to change who belongs to the organization, arrange a separate area for the team, and tidy up keys. He wants his project tooling to handle this.

The Admin API does that work from code. In a Claude Console organization, the kind meant for building with the Claude API, it manages three things: members, workspaces, and Developer API keys. A workspace is where a request to Claude runs, and an added workspace can have its own members, spend limits and rate limits. Developer API keys call Claude in one workspace or several. He starts by having an admin create a Console Admin API key, since only admins can, and then his tooling calls the Admin API.